Starting from the platform that hosts Claude, a TypeScript developer can find the client and then the Anthropic SDK package containing it. Amazon Bedrock uses `AnthropicBedrockMantle` or `AnthropicBedrock`, from `@anthropic-ai/bedrock-sdk`. Claude Platform on AWS uses the beta `AnthropicAws`, from `@anthropic-ai/aws-sdk`. Microsoft Foundry uses `AnthropicFoundry`, from `@anthropic-ai/foundry-sdk`. Claude Models on Google Cloud uses `AnthropicVertex` from `@anthropic-ai/vertex-sdk` when Google managed, and the beta `AnthropicGoogleCloud` from `@anthropic-ai/google-cloud-sdk` when Anthropic managed. Add whichever package applies:

```bash
npm install @anthropic-ai/bedrock-sdk
npm install @anthropic-ai/aws-sdk
npm install @anthropic-ai/foundry-sdk
npm install @anthropic-ai/vertex-sdk
npm install @anthropic-ai/google-cloud-sdk
```